**Q: How detailed do the "who's affected" and "what data" parts have to be in the aia-generation skill's default assessment?**

Quite detailed. The default AI impact assessment template of the aia-generation skill (ai-governance-legal plugin, anthropics/claude-for-legal) rejects generic entries in both places. Under Affected parties, "Harm if wrong" must be the "most realistic worst case — specific, not generic". That part also records whether the system acts on employees, customers or third parties, how many people and how often, and any vulnerable groups in scope.

Under Data inputs, the categories must be specific fields rather than "user data". The template also asks whose personal data is used, if any, whether data leaves the perimeter and to which vendor, and how the model was trained: company data used, foundation model, or fine-tuned on a named dataset.